The only developer behind a newsletter marketing tool keeps a calendar reminder to open the server console each morning and look for flagged agent sessions. On busy days the reminder gets dismissed.

Risk detection in self-hosted Claude Managed Agents, the feature in which Claude reviews agents' sessions every day, can deliver that news by email. A message goes out when a daily check finds new high-risk sessions or pauses an agent. An alert might say, for example, that Marketing Bot has a new high-risk session, flagged for using a credential it wasn't given.

Setting up email is a best practice for risk detection. It takes one piece of configuration: connect a mail server to the self-hosted Claude Managed Agents server once, and risk detection can then send alerts.